The cold-start-interview skill of the commercial-legal plugin, in Anthropic's claude-for-legal repository, records AI/ML answers per dimension in the practice profile, the file describing the team's practice. They go under this heading:

```
## AI/ML training rights
```

The skill accepts "Hard no across the board" as a valid answer, with one condition: it must be written out as seven explicit hard nos, one for each of the seven dimensions, not as a single entry.